**Prompt injection through what a subagent reads**

Content read by a subagent, an agent that a Claude Code session delegates work to, is one route for indirect prompt injection. In that kind of attack, instructions are hidden inside material a model reads instead of coming from the user. Claude Code 2.1.210 addressed this route. Its changelog records that the release hardened the Agent tool against injection carried in such content.